**The SDK thread helper's automatic replay**

The SDK thread helper manages requests for message threads, the Claude API beta (`message-threads-2026-08-12`) that stores a conversation on the server. After a continue request fails with `thread_not_found`, the helper sends the replay, a new create request with the full conversation, once by itself. It leaves out the `cache_control` breakpoints of earlier turns when doing so. One thing it might not leave out is a response that stopped with `schema_enforcement_failed`, which can appear in that create request.